A string comparison against `credential-exposure` will not match `credential_exposure`, and the Claude Enterprise Plugins API can return either one. Hyphens go to SDK and `ant` CLI releases that send the `ce-plugins-2026-09-01` beta header, while requests that omit it receive underscores. The affected field is `content_scan.reason`, so review any logic that tests its values ahead of an SDK or CLI upgrade.